**Worked example: a data grid in a new React app with the Dx Devextreme plugin**

A developer is starting a React project and wants to show a list of orders in a DevExtreme grid. Dx Devextreme, the DevExpress plugin in the Claude marketplace, has a skill for each of the three parts of this job.

**Step 1: set up the project.** The skill `devextreme-app-setup` sets up DevExtreme in an app that is either new or already exists. It scaffolds a project, installs `devextreme` together with its UI wrapper, picks the version and loads a theme. React is one of the app types that it handles, alongside Angular, Vue, jQuery and ASP.NET Core (Razor).

**Step 2: configure the data layer.** The grid needs data, and `devextreme-datasource` is the skill that helps configure DevExtreme's data layer. That layer includes DataSource, ArrayStore, LocalStore, ODataStore and CustomStore. A question from the developer about setting up an ArrayStore or a CustomStore for the orders falls to this skill.

**Step 3: build the grid.** The DevExtreme DataGrid component is also called dxDataGrid, and `devextreme-datagrid` helps developers use it. Its topics include DataGrid configuration, columns and data binding, so defining the order columns and binding them to data belong here.

**Changing the framework.** The same three skills would apply if the project used something other than React. The plugin's skills cover five targets in all: Angular, React, Vue, jQuery and ASP.NET Core Controls.